Knitters write in whenever a pattern from a yarn shop's design agent omits the gauge or skips a size. The developer tried ending the prompt with "double-check your work," which leaves the author of the pattern marking its own homework, and a staff member still proofreads every draft.

Outcomes in Claude Managed Agents move the checking elsewhere. An outcome is a target result for a session together with a rubric. A separate grader uses the rubric to check the agent's work, and the checking goes on until the target is met.

Here the target could be a complete cardigan pattern. The rubric would spell out the shop's requirements: gauge stated, yarn quantity given, stitch counts for all six sizes, every abbreviation defined. The grader, which is separate from the agent writing the pattern, measures the work against those points.